A model-graded judge is the fallback scoring method in a minimal eval for Claude API cost optimization. It is acceptable when nothing cheaper exists, but its calls are API spend and need approval like any other run. The alternatives to consider first are golden answers to diff against, a short rubric that a person scores, and an automated checker that confirms tests pass, JSON validates or required fields are present. The choice goes to whichever is cheapest for the workload.